**Why the self-hosted Agent Proxy refuses a request that needs a referenced secret**

Suppose a credential is saved in claude.ai as a secret reference, meaning `secret:<id>` with the real value kept on the proxy's side. A request needs that value, but its destination isn't among the hosts that the matching secrets file entry permits. Claude Code's self-hosted Agent Proxy refuses that request and doesn't attach the value. Only requests to the permitted hosts receive it. The list that decides this is the entry's `allowed_hosts`, written for example as `allowed_hosts: [api.example.com]`.